**We already export Claude chats and files through the Compliance API. I assume session transcripts mean requesting another key and getting a new permission approved?**

You can skip that. The session endpoints, which return transcripts from Claude apps and agents for Claude Enterprise organizations, require a Compliance Access Key that carries the `read:compliance_user_data` scope. The chat, file, and project endpoints use that same key and that same scope.

Since your existing export already authenticates this way, it has what the session endpoints need. No additional key has to be issued, no extra scope has to be granted, no setting has to change, and no client update is required.